The report generation command in the anthropics/claude-code-monitoring-guide repository is a single `claude -p` call. Its prompt tells Claude to use the Linear MCP integration to analyze the team's velocity for the last sprint, then to combine that analysis with Claude Code metrics written into the prompt as JSON. The whole prompt is a double-quoted shell string, and the JSON's own double quotes are escaped as `\"`. The command begins like this (excerpt, with sample values):

```bash
claude -p "Using the Linear MCP, analyze our team's velocity for the last sprint and combine with these Claude Code metrics:

{
  \"claude_code_sessions\": 42,
  \"total_cost\": 103.45,
```